**Four change requests and where each one lands (Claude Managed Agents, Go)**

A Go service runs a release-notes agent on Claude Managed Agents. The agent is a persistent object holding `Model`, `System` and `Tools`; a session is a single run that refers to it. Four requests arrive in one week.

**Request 1: "Use a different system prompt for today's trial run."** The prompt is agent configuration, yet a one-off change does not require touching the agent. The trial session passes the `agent_with_overrides` form of `agent`. No other session is affected by the override.

**Request 2: "Change the prompt for good."** This is an update, so it belongs to the control plane (create and update). Under Anthropic's recommended setup, the agent's definition is a version-controlled file, as is the environment's, and `ant apply` syncs the edit. Application code keeps to the data plane, which consists of sessions started with the stored agent ID.

**Request 3: "Run against one specific agent version."** The session's `Agent` field switches from the ID-only `OfString` variant to the typed one. With the ID in `storedAgentID` and the version number in `pinnedVersion`:

```go
Agent: anthropic.BetaSessionNewParamsAgentUnion{
    OfBetaManagedAgentsAgent: &anthropic.BetaManagedAgentsAgentParams{
        ID:      storedAgentID,
        Version: anthropic.Int(pinnedVersion),
    },
},
```

On Go SDK 2.16.0 or older, write `OfBetaManagedAgentsAgents` with a final `s`.

**Request 4: "Have the endpoint create its agent on each call, so we can drop the saved ID."** The team declines. `agents.New` should not run in the request path: the agent is created one time, and its saved ID is handed to every `sessions.New` call that follows.